**I've got working Managed Agents code in another language plus some cURL requests. Can I translate the names into PHP by pattern?**

Don't rely on it. Classes, methods, namespaces and fields in the Anthropic PHP SDK can't be safely extrapolated from cURL request shapes or from a different language's SDK. The PHP bindings for Claude Managed Agents include names such as `Anthropic\Beta\Agents\BetaManagedAgentsAgentToolset20260401Params` and the named argument `environmentID:`, and these have to be exact.

Whenever you need a class, method, namespace, field or behavior that you haven't seen in a PHP example, confirm it in the PHP SDK repository or on the relevant documentation page before writing the call.